A university lecturer preparing a class on early-stage companies wants a single reading that shows real founders using an AI coding assistant across very different businesses. Anthropic's article "How three YC startups built their companies with Claude Code," published November 17, 2025, fits that need. It profiles three companies from the accelerator Y Combinator (YC), each listed with its batch label: HumanLayer (F24), Ambral (W25) and Vulcan Technologies (S25). The three cover distinct ground. HumanLayer built its entire platform with Claude Code and pioneered context engineering practices, Ambral was scaling AI-powered account management with workflows driven by sub-agents, and Vulcan Technologies was using Claude Code to tackle regulatory complexity for the government and industry. Anthropic spoke with all three startups for the piece.